**Q: I saw that changing effort and tools right after compaction came out cheaper than changing nothing. Is that some caching bonus?**

No. In Anthropic's August 24, 2026 triage-agent test on Claude Sonnet 5 with the 5-minute prompt cache, sessions that made both cache-breaking changes on the first request after the first compaction (the summarizing of a long context) cost $0.75 USD, against $0.81 USD with no changes. The cache re-write costs of those two groups differed by under $0.01 USD, so caching was effectively a tie. Two other things explain the lower total. The changed sessions ran at low effort until the switch, while the unchanged ones used the default effort throughout. Two unchanged sessions also compacted a second time near the end.